During a review of a Claude Managed Agents memory store (public beta), your own backend code can drop a bad entry directly, from the host side. Two identifiers are needed: the `mem_...` ID of the memory, which is one text file in the store, and the `memstore_...` ID of the store holding it. Pass both to `memories.delete` in the Python SDK:

```python
client.beta.memory_stores.memories.delete(
    mem.id,
    memory_store_id=store.id,
)
```